**We don't want feature branches or manual runs deploying. How do I lock the rule down?** Only a push to `main` in our one GitHub repository should be able to authenticate to the Claude API.

Put four claims in the `match` argument of your `anthropic_federation_rule`:

```hcl
match = {
  claims = {
    repository_id       = var.github_repository_id
    repository_owner_id = var.github_repository_owner_id
    ref                 = "refs/heads/main"
    event_name          = "push"
  }
}
```

The first two identify the repository and its owner by numeric ID, held in string variables that you declare and set. `ref` restricts the branch, and `event_name` restricts the trigger, so the rule applies when a push to that repository's main branch starts a workflow run. The Anthropic Terraform provider's example matches claims rather than the OIDC token's subject, because GitHub Actions writes the subject in more than one format.